Marek runs a recipe site and is building an agent that edits ingredient lists. He does not want it running shell commands, so he added a sentence to its instructions asking it not to. He would rather the tool were simply off.

Claude Managed Agents (beta, `anthropic-beta: managed-agents-2026-04-01`) lets him disable a tool individually. The built-in tools arrive through the `agent_toolset_20260401` entry of the agent's `tools` array, and that entry has a `configs` array for per-tool settings. An object there with the tool's `name` and `"enabled": false` turns that one tool off. For the shell tool, the object is `{ "name": "bash", "enabled": false }`:

```json
{
  "type": "agent_toolset_20260401",
  "default_config": { "enabled": true, "permission_policy": { "type": "auto" } },
  "configs": [
    { "name": "bash", "enabled": false }
  ]
}
```

Marek includes the entry when calling `POST https://api.anthropic.com/v1/agents`. Further tools, such as `web_fetch` and `web_search`, are disabled by adding one object each.